Diego often works through Claude Code cloud sessions and Remote Control sessions. Commits from those sessions carry an extra trailer with a claude.ai address, and his pull request descriptions show a link too. He finds it cluttered and has been removing both by hand.

The setting behind them is `attribution.sessionUrl`, a Boolean that defaults to `true` and is valid in any settings file. When it is `true`, Claude Code tells Claude to add the claude.ai session link to commits and pull requests from a cloud or Remote Control session. On commits the link takes the form of a `Claude-Session` trailer, and in pull request descriptions it is a URL. Setting the key to `false` omits it:

```json
{
  "attribution": {
    "sessionUrl": false
  }
}
```

The co-author trailer and the pull request attribution text have their own keys, `attribution.commit` and `attribution.pr`.